**Getting out of agent view**

After running `claude agents` from your shell, you can get back to that shell with one key. If you instead reached Claude Code's agent view by backgrounding a conversation with `←`, the same key puts you back in that conversation rather than the shell. In both cases the key is `Esc`. Shortcuts may be revised while agent view remains a research preview.